**Claim and correction: "Test setup passed, so our AWS policy exception is complete"**

*Setting.* An AWS administrator is connecting an Amazon S3 bucket as customer-owned storage for Enterprise Frontier Safeguards (EFS), a beta that keeps a workspace's Sealed Safety Data in the customer's own cloud account. An AWS organization policy restricts outside accounts, and the administrator wants an exception narrower than the account-wide one. **Test setup** is the Claude Console check of the connection.

*Claim 1: A passing test would prove the exception.* It wouldn't prove all of it. **Test setup** never tries the `review` role, so a pass says nothing about whether Anthropic's roles starting with `anthropic-review-broker-` are covered. The exception's text has to be checked for that prefix.

*Claim 2: Allowing `sts:AssumeRole` is sufficient.* Two calls are required: `sts:AssumeRole` and `sts:SetSourceIdentity`. They come from IAM roles in Anthropic's AWS account under two prefixes, `anthropic-storage-broker-` and `anthropic-review-broker-`.

*Claim 3: Anthropic's callers use S3 and KMS directly.* They don't. The two calls reach only this setup's roles, in the AWS account where the bucket lives, and the setup files allow Anthropic's callers nothing beyond that. The S3 and KMS work is then done as the setup's roles, which are your account's own principals.

*Claim 4: The narrow exception is a proven route.* An exception that allows both calls should be enough. The only exception under which Anthropic has seen **Test setup** pass, however, is the account-wide one.